**Exact names of the async browser and computer toolset classes in the Anthropic Python SDK?**

They are `BetaAsyncAbstractBrowserToolset20260801` for the browser use tool and `BetaAsyncAbstractComputerToolset20260801` for the computer use tool. Both names begin with `BetaAsyncAbstract` and end with `20260801`, and only the word `Browser` or `Computer` in the middle differs. The browser and computer toolsets are in beta, and Anthropic's Python browser toolset guide and Python computer toolset guide cover these async classes. The SDK doesn't include the browser, desktop or driver, so supplying those remains your job.